The environment `default` comes from the Helm charts of self-hosted Claude Managed Agents on Kubernetes. Use it instead of the quickstart's `compose-sandbox` when you start a first test session. The agent answers with the hostname of the pod that ran its command, and `kubectl -n cma get pods` lists a pod with that name beside the dispatcher's. By default, the pod is removed about 5 minutes after the agent's turn ends. If you don't see it, have the agent run `hostname` again. Press Ctrl+C to leave the chat.